A law student in a clinic who needs a first version of an eviction answer, an asylum application, a protective order petition or a demand letter can get one from a practice-area template, formatted for the clinic's jurisdiction. What comes back is not final work product: it still needs the student's analysis and revision, followed by the professor's review, before it leaves the clinic. The tool that supplies these starting points for motions, letters, petitions and declarations is the draft skill of the legal-clinic plugin in Anthropic's claude-for-legal repository on GitHub.